Nadia, an IT technician, is cleaning up a colleague's Windows laptop. Two old projects that sandboxed sessions could write to are out of reach: one is on a locked encrypted drive, and the other was on a disk that has died.

Anthropic Sandbox Runtime (srt), in alpha on Windows, keeps write grants between sessions. A kept grant on an unreachable volume (an unattached disk, a drive with no media, a locked BitLocker volume, a share that does not answer) cannot be taken off, but `srt-win acl forget` still succeeds. The grant is listed as pending, and the next session start, `forget` or uninstall removes it once the volume is back, wherever the directory has moved on it.

For the dead disk, Nadia runs:

```
srt-win acl forget --drop-pending <path>
```

This gives the record up and says what it leaves behind. Nothing else drops one.